**Coming from raw JSON requests, I expected to fill in some options struct for the extras. How do I add adaptive thinking and high effort in Rust?**

There is no separate step: chain them on the same builder as everything else. In the Anthropic Rust SDK (beta), each optional parameter is a method on `MessageCreateParams::builder()`.

```rust
let params = MessageCreateParams::builder()
    .model(Model::ClaudeOpus5_6)
    .max_tokens(1024)
    .messages([MessageParam::user("Hello, Claude")])
    .system("Be brief.")
    .thinking(ThinkingConfigAdaptive::new())
    .output_config(OutputConfig::new().effort(EffortLevel::High))
    .build();
let message = client.messages().create(params).await?;
```

`.system()` takes the system prompt. `.thinking()` takes the thinking configuration, here `ThinkingConfigAdaptive::new()`. Effort sits one level down: you set `EffortLevel::High` on an `OutputConfig` and hand that to `.output_config()`.